A script at a weather-balloon startup mirrors vendor containers into the team's own registry overnight, and someone checks them the next morning. An engineer wants to add the images that connect Claude to the launch-log server to that script.

For the Claude Enterprise MCP tunnel stack, the check has to come first. Verify the release at its public addresses, before anything is copied. Then copy the release by digest, using a tool that leaves the digest unchanged; `crane copy` is one such tool. An unchanged digest matters on Helm, where you set only `repository` under `gateway.image` and `tunnel.client.image` and the chart's own digests apply to your copies.

The final step is to point the Helm or Docker Compose deployment at the copies. Each later upgrade needs its new images copied beforehand.